Counsel must verify the governing rule before anyone acts on a subpoena triage produced with Anthropic's claude-for-legal repository. The rule research in Step 0 yields the operative rule for that one subpoena, but no independent check follows on whether the rule is current or how local variants change it. Validating rules across jurisdictions is a task that the subpoena-triage skill of the litigation-legal plugin expressly leaves undone, so it flags the rule for counsel instead.